**`tool_choice` under adaptive thinking: forcing versus `auto`**

`tool_choice` controls whether a Claude API request forces a tool call. With adaptive thinking, where Claude thinks when the request calls for it, the forcing values `any` and `tool` work, but the response begins with the call and contains no thinking block. Models that don't support forced tool use reject these values on every request. For thinking ahead of the call, set `tool_choice` to `auto` and state in the prompt when the tool should be called.